No connection in self-hosted Claude Managed Agents starts at the server and ends at the programs that run an agent's shell and file tools. Those programs, like your applications, are the side that connects. Along with every piece of work they take, they receive a token that the server generated, one of the credentials that the server accepts. These programs are called workers.